**How to set up a Slack channel for Claude Tag with curl**

1. Collect Slack's identifiers for the channel (starting with `C` or `G`) and its workspace (starting with `T`). Your organization must own the workspace.

2. Call Set Up Slack Channel, a beta endpoint of the Claude API. This request also turns Claude on in the channel and stores a short instruction:

```bash
curl https://api.anthropic.com/v1/organizations/claude_tag/slack_channels \
    -H 'Content-Type: application/json' \
    -H 'anthropic-version: 2026-10-21' \
    -H 'anthropic-beta: experimental-claude-tag-2026-10-21' \
    -H "Authorization: Bearer $ANTHROPIC_API_KEY" \
    -d '{
          "slack": {
            "channel_id": "C0456EFGH",
            "workspace_id": "T0123ABCD"
          },
          "settings": {
            "enabled": true,
            "instructions": "Keep replies short."
          }
        }'
```

3. On a 200, read the returned object. Its `type` is `"slack_channel"`, and it holds `id`, `created_at`, `updated_at`, `settings`, `slack` and `sources`. The `slack` field carries `channel_id` and `workspace_id`. The `sources` field tells you which settings level each value comes from, and a setting that comes from the channel itself shows up there as `{"type": "slack_channel", "slack_channel_id": ...}`.

4. On any other status, look at `error.details.error_code` in the response body, which identifies the errors specific to this endpoint. The Claude API's general HTTP errors can come back as well, so plan for failures that match none of the endpoint's codes.

5. If the status is 403, use the code to tell the cases apart, because four of them share it: `api_key_scope_missing`, `claude_tag_writes_not_enabled`, `compliance_configuration_restricted` and `organization_level_scoped_api_key_required`.

Sending the request again is allowed. A channel that is already set up, whether in claude.ai, by Claude's first use in it or by an earlier request, is returned as the existing channel.